**Q: I finished connecting a service in Claude Tag, but Claude keeps telling me it can't reach it. Where do I start?**

Begin with the checks at the top of the Troubleshoot Claude Tag setup page. Next, confirm that the channel actually has the connector: under **Claude's access**, go to the **Channels** tab, open the channel's page, and look for the connector in that page's **Claude's access** table. After that, rerun your test in a new thread. The same troubleshooting page has two entries on connector failures, one for a connection that works in one channel but not another and one for the message "I hit an authentication error and couldn't finish this turn".